A publisher's engineer builds a searchable archive of editorial work done in Claude Enterprise projects. After an organization-wide listing of cloud sessions, she finds that older project threads and some scheduled runs are absent.

The Compliance API's remote session list, `GET /v1/compliance/apps/sessions/remote`, returns sessions from the new projects experience but can leave some out:

* With or without a project filter, it can omit sessions that started before November 13, 2026.
* Without the filter, it also omits sessions that started before the Compliance API covered these projects for the organization.
* Without the filter, it also omits runs of the project's Claude Code scheduled tasks that have a session of their own.

The project filter is the `project_ids[]` parameter, which takes project IDs prefixed `chan_`. Adding per-project requests with it lists the sessions from before coverage began. Sessions from before November 13, 2026 can remain missing even then.